`claude-ssh.zst` is the compressed download of Claude Desktop's remote server, also called the SSH helper, which administrators preinstall on Linux hosts for SSH remote sessions. Fetch it with its manifest into an empty folder on a Linux machine, then unpack it to a file named `server`. `HELPER` holds the `SSH helper version` from the Claude Desktop release notes, and `HELPER_BUILD` holds the build, such as `linux-amd64`.

```bash
HELPER="<SSH helper version>"
HELPER_BUILD=linux-amd64
curl -fsSL -o helper-manifest.json "https://downloads.claude.ai/claude-ssh-releases/$HELPER/manifest.json"
curl -fsSL -o claude-ssh.zst "https://downloads.claude.ai/claude-ssh-releases/$HELPER/$HELPER_BUILD/claude-ssh.zst"
zstd -d claude-ssh.zst -o server
```